**Q: A coworker told me to try "Ultrareview" in Claude Code. Is that a subscription tier or something?**

Ultrareview is a Claude Code feature for reviewing code, not a plan. (Ultra is the name of a plan, alongside Pro, Max and Team, which may be where the mix-up comes from.) What Ultrareview does is run a deep code review in a cloud sandbox, and the review is multi-agent, meaning several agents take part in it. Reach for it when the job is an in-depth review of code. For work that should recur on a schedule or respond to GitHub events, the Claude Code feature to look at is cloud scheduled tasks.